**Commit history: connecting a wiki's MCP server to a Docker Compose stack**

These commit messages come from an illustrative configuration repository for self-hosted Claude Managed Agents. The goal is agent access to `wiki.internal.example.com`, a Model Context Protocol (MCP) server that provides tools for an internal wiki.

**1. Mount the private CA certificate**
`.env` had no `SSL_CERT_FILE`. Placed `ca.pem` next to `docker-compose.yml`, ran `chmod go+r ca.pem`, and uncommented the mount to `/etc/cma-server/ca.pem`. A `cma-server` service with its own `volumes:` list needs the mount there too. Set `SSL_CERT_FILE=/etc/cma-server/ca.pem` in `.env`. To deploy, run `docker compose up -d --force-recreate cma-server` from a terminal without `ANTHROPIC_`, `CMA_`, `SSL_CERT_`, or proxy variables, reusing the `COMPOSE_FILE` value or `-f` options the stack started with.

**2. Allow the wiki host**
Added the hostname to `mcp.allowed_hostnames` in the settings file and applied the change.

**3. Mark the host private**
The agent saved, yet its MCP tools were missing. The name resolves only to an address in `172.16.0.0/12`, and by default the server connects to allowed hostnames at public addresses only. Names in that range, `10.0.0.0/8`, or `192.168.0.0/16` also go in `mcp.private_hostnames`. We control this name's DNS records, which is the condition for listing it. Applied.

**4. Restrict the port**
The host runs other services, and a portless allowed entry lets anyone who can save an agent point it at any port there. The private entry stays portless. Applied.

```yaml
mcp:
  allowed_hostnames:
    - wiki.internal.example.com:443
  private_hostnames:
    - wiki.internal.example.com
```